A pest-control company's scheduling service has run on `claude-sonnet-4-6` without trouble, and nobody wants to switch models in the busy season. Now dispatch wants address, pest type and visit date pulled from customers' messages as fixed fields. Does that force an upgrade?

It does not. Structured outputs on Claude Platform make Claude's response follow a JSON schema sent with the request, and six Claude 4.x models support them: `claude-sonnet-4-6`, `claude-haiku-4-5-20251001`, `claude-opus-4-5-20251101`, `claude-opus-4-6`, `claude-opus-4-7` and `claude-opus-4-8`. In the Anthropic Python SDK:

```python
import anthropic
from pydantic import BaseModel

class Visit(BaseModel):
    address: str
    pest_type: str
    visit_date: str

client = anthropic.Anthropic()
message = "Wasps under the eaves at 14 Alder Rd. Can you come 2024-08-05?"

response = client.messages.parse(
    model="claude-sonnet-4-6",
    max_tokens=4096,
    output_format=Visit,
    messages=[{"role": "user", "content": f"Extract the visit request from: {message}"}],
)
print(response.parsed_output)
```